**When to ask for more reps, and when to keep a merge**

One rep lost on a task unrelated to the merge, with nothing in the trace to explain it, is not enough to judge by, so the recommendation is to run more reps. A merge whose scores hold gets a recommendation to keep it; after the person agrees, the two original subagents' prompts and code are removed and the new agent is added to the inventory with a verdict of its own. Anthropic's single-agent-loop-kit labels these outcomes "Unclear" and "Holds" in step 2, "Merge two subagents".